**Writing the rollout plan for customer tagging across Bedrock, Vertex AI and Foundry. In what sequence should the steps go?**

Claude's end-customer attribution on those clouds has three steps in a fixed order:

1. Create the user profiles (one record per end customer) in a Claude API organization. For Amazon Bedrock and Vertex AI, an organization on Claude Platform on AWS works too.
2. Link the cloud side to that organization: the AWS account, the Google Cloud project, or the organization that holds your Foundry resource.
3. Start sending the profile ID on requests, only after the link exists.

Put two limits in the plan. Microsoft Foundry supports this only for deployments hosted on Anthropic. Bedrock takes the ID only on certain models and endpoints, and elsewhere it can return a 400.